**Overriding the token prices behind session budgets**

Anthropic's list prices, as they stood at the server's release, are what a self-hosted Claude Managed Agents server starts from when it works out a session's cost for session budgets. An operator can replace them for selected models and leave the rest on their defaults. Each override gives an `input` and an `output` price in US dollars per million tokens, written in quotes, such as `"15"`. The overrides go in `pricing.models`, which can be set only in the settings file.